The maintainer of a JavaScript project keeps spotting misspellings after branches are merged. Some contributors use Windows, and she wants one command that anyone can run to check their changes.

A call to `claude -p`, Claude Code's non-interactive mode, can be wrapped in a build script to act as a project-specific linter or reviewer. This `package.json` script pipes the diff against `main` into Claude:

```json
{
  "scripts": {
    "lint:claude": "git diff main | claude -p \"you are a typo linter. for each typo in this diff, report filename:line on one line and the issue on the next. return nothing else.\""
  }
}
```

Contributors run it with `npm run lint:claude`. Because the diff is piped in, Claude needs no Bash permission to read it. The escaped double quotes keep the script portable to Windows.